`google/gemini-2.5-pro`, used through OpenRouter, is the model that the Zoom plugin's RTMS AI integration guide recommends for production. The guide says that it supports vision and XML tagging. This recommendation follows the guide's list of limitations of free OpenRouter models (Gemma, Qwen, DeepSeek), one of which is the lack of image support. The guide belongs to the partner-built Zoom plugin for Claude in anthropics/knowledge-work-plugins.